One setting on a Claude Managed Agents deployment determines if the agent may carry on with its work and answer messages during the time its tool calls are running. Every session the deployment creates is subject to it. Terraform shows it through nested `enabled` and `disabled` attributes under the read-only `async_tools` attribute of `anthropic_beta_deployment`, a data source in the public beta Anthropic Terraform provider.

```hcl
output "async_tools_enabled" {
  value = data.anthropic_beta_deployment.example.async_tools.enabled
}
```